**Half of my Wrike day is people stuff: leaving comments, working out who's who, checking on sign-offs. I assume the Wrike plugin for Claude has tools for all three?**

That assumption holds. The Wrike plugin listed in the Claude marketplace has a pair of tools for each of those areas. Comments are handled by `create_item_comment` and `get_item_comments`, one for writing a comment on an item and one for retrieving an item's comments. For people, the plugin includes the user tools `get_users` and `search_users`. Sign-offs fall under approvals, where the listed tools are `get_approvals` and `search_approvals`. Those six tools are part of the 24 that the listing names.